Porting an image feature between platforms that serve Claude raises three questions. Does the target accept URL and `file_id` images, or only base64? Is there a tighter size limit, like the 5 MB per base64-encoded image for Messages API calls on Amazon Bedrock? Is Claude Managed Agents listed alongside the Messages API? A fourth question, whether vision is restricted to certain models, has one answer everywhere: each platform's vision availability covers all models.